**Managing agent routing profiles in Zoom Contact Center**

Updating an agent routing profile's details in Zoom Contact Center takes a PATCH request to `/contact_center/agent_routing_profiles/{agentRoutingProfileId}`. DELETE on that path removes the profile, and GET reads it. Tasks that involve no particular profile ID use the shorter `/contact_center/agent_routing_profiles`, where POST creates a profile and GET lists them. The API reference in the partner-built Zoom plugin (anthropics/knowledge-work-plugins) gives the single-profile read the operation ID `getAgentRoutingProfile`.